**Telling the Claude API which skill gets a new version**

When uploading a new skill version, the request has to name exactly one skill. It does so with the skill's unique string identifier, a value such as `skill_01JAbcdefghijklmnopqrstuvw`, placed in the URL. Code shouldn't depend on how long that value is or how it is shaped, because both may change over time. In the Create Skill Version route, `POST /v1/skills/{skill_id}/versions`, this value is the `skill_id` path parameter.